To write a Python script and then run it in the sandbox, Claude needs a way to create files and a way to execute shell commands. On the Claude API, adding the code execution tool (`name` `code_execution`) to a request supplies both capabilities automatically, as sub-tools. Viewing, creating, and editing files, code included, is the job of `text_editor_code_execution`. Shell commands go through `bash_code_execution`.